A labor policy researcher wants to know whether conversations workers have with a support tool could ever inform advocacy without exposing any one person. Alistair Stephenson, Chief Strategy and Impact Officer of the National Domestic Workers Alliance (NDWA), spoke to this about Ask Aya, NDWA's AI support tool built on Claude. He said that, done safely and responsibly, Ask Aya can help NDWA understand the patterns workers are facing across the economy. Those patterns could strengthen three areas of NDWA's work: campaigns, policy work, and standards-setting. His condition was that this happen "without compromising individual worker privacy." NDWA's existing practices give context: it deletes user conversation data after seven days, and senior director of product Laura Liibbe said it anonymizes and aggregates conversations and does weekly monitoring to pull out themes.